Sellers who want ready-made help in Claude Cowork with finding prospects, drafting personalized outreach, planning deals, getting ready for calls or keeping a pipeline in order can add one package that covers those jobs. It also includes forecast-hygiene skills such as `/pipeline-review`, built to score opportunities and point out risk, which serve as a base to start from. That package is the Sales plugin, and its availability can depend on an admin who manages plugins.